# Reference: Thread Lifecycle Events in Claude Managed Agents

A multiagent session in Claude Managed Agents (beta, `managed-agents-2026-04-01`) runs each agent in a thread, an isolated event stream with its own history. The session stream reports the life of these threads through five event types. All five carry `session_thread_id` and `agent_name`, which identify the thread and the agent running in it.

| Event | What it tells you |
|---|---|
| `session.thread_created` | A new thread now exists. |
| `session.thread_status_running` | The thread began activity. |
| `session.thread_status_idle` | The thread is waiting for input, or has paused at the session's shared budget. |
| `session.thread_status_rescheduled` | A retryable error occurred and the thread is rescheduling. |
| `session.thread_status_terminated` | The thread has ended. |

Two of the events add a field. `session.thread_created` includes `workflow_run_id`. When the thread belongs to a dynamic workflow run (a run the agent starts to handle work with many pieces), the field holds that run's id; for any other thread it is `null`. `session.thread_status_idle` includes `stop_reason`, shaped like `session.status_idle.stop_reason`, and the value `budget_reached` marks a pause at the budget.

The two events that can involve errors differ in outcome. Rescheduling follows an error that can be retried, while termination can follow an unrecoverable one. Termination has harmless causes as well. Archiving a thread terminates it, and so does the end of an advisor consultation: an advisor is a model the primary thread consults mid-turn, and its consultation thread terminates once the consultation is over. These causes are examples, and a `session.thread_status_terminated` event does not by itself prove a failure.